Two friends compare notes on piping Telegram messages into Claude Code. Amara, who authenticates with an Anthropic Console API key, had it working right away. Jun, signed in through his employer's claude.ai Team plan, followed the same steps and received nothing.

Both are using Claude Code channels, a research preview feature where an MCP server pushes events into a running session, and the default availability depends on authentication. On claude.ai Team and Enterprise plans, channels are blocked until an Owner enables them, so Jun needs his organization's Owner to act. With Anthropic Console API key authentication, channels are permitted by default. There is one exception for Amara: if her Console organization deploys managed settings, channels are blocked until `channelsEnabled` is set in them. Channels aren't available on Amazon Bedrock, Google Cloud's Agent Platform, or Microsoft Foundry.